**Getting Cowork saving files again under managed-only permission rules**

Administrators who enforce `allowManagedPermissionRulesOnly` in Claude Code remove the edit pre-approval that Cowork, in the Claude Desktop app, gives its working folders. Writes can come back without dropping the key, and the change shows up in a new Cowork session once the policy is deployed. The fix belongs in whichever managed source Claude Code selects, which for fleets under MDM means the MDM policy and not a standalone `managed-settings.json`. Both accept the same keys. List each connected folder as an allow rule, using `//` for an absolute path:

```json
{"allowManagedPermissionRulesOnly": true, "permissions": {"allow": ["Edit(~/CoworkProjects/**)"]}}
```